**I'm new to this. We have several outlets and a pile of card machines, and I'd like to know what Claude can call to look at them through Pine Labs One. What are the tools named?**

The Pine Labs One connector for Claude lists several tools for merchant, store, terminal and support data. At the merchant level there is `getMerchantOverview`. Stores are covered by three tools: `getStoreList`, `getStoreDetails` and `getStorePerformance`. Your card machines, the POS (point-of-sale) terminals, fall under `getPosTerminals`. On the support side, the listed tools include `getIssueCategories` and `getTicketStatus`. Whatever they return is scoped to the Pine Labs merchant account that is signed in.